Before switching on automated review of his team's pull requests (PRs), Tomás, a DevOps engineer at a ticketing company, wants a checklist so that the rollout doesn't stall halfway.

To put Claude in the PR review loop, he needs these in place:

- An updated `CLAUDE.md` file, which Claude's review reads.
- Defined subagents.
- Skills, if the review passes are to enforce written policies.
- A repo with the Claude integration installed. That is either the managed Code Review service, enabled by an Owner of the Claude organization, or the claude-code-action running in the company's own CI.
- Branch protection that requires a code owner's approval.

The last item matters because Claude's findings do not approve or block a PR on their own. Skills are the one conditional item: Tomás needs them if the passes are meant to enforce policies the company has written down.